**Q: What is an AI "center of excellence," and what would one do day to day in a pharma or biotech organization?**

In Anthropic's Enterprise AI Transformation Guide for Life Sciences, centers of excellence are specialized teams dedicated to sustaining and expanding an organization's AI capability, and the guide recommends establishing them. It describes three kinds of work for these teams. They develop best practices across functions, they provide technical support and troubleshooting, and they systematically test new use cases. Step 3 of the guide, "Scale impact," counts centers of excellence that include scientific domain experts among the things needed to move from successful pilots to organization-wide adoption.